Kofi administers Claude Platform on AWS for a game studio. The collector that receives Claude's exported spans still carries a label from a retired project, and he wants one terminal command to fix it.

That collector is a telemetry destination, an OTLP/HTTP endpoint for OpenTelemetry spans, and the Update a Telemetry Destination endpoint edits it. The curl pattern on Claude Platform on AWS is:

```bash
curl https://aws-external-anthropic.$AWS_REGION.api.aws/v1/organizations/telemetry_destinations/$DESTINATION_ID \
    -H 'Content-Type: application/json' \
    -H 'anthropic-version: 2026-10-21' \
    --aws-sigv4 "aws:amz:$AWS_REGION:aws-external-anthropic" \
    --user "$AWS_ACCESS_KEY_ID:$AWS_SECRET_ACCESS_KEY" \
    -H "x-amz-security-token: $AWS_SESSION_TOKEN" \
    -H "anthropic-workspace-id: $ANTHROPIC_AWS_WORKSPACE_ID" \
    -d '{}'
```

The empty body is only a placeholder, because an update must send at least one field. Kofi replaces it with `-d '{"display_name": "Studio collector"}'`; the name can be 1 to 255 characters. Fields he omits keep their stored values. If another request changes the destination during the update, he gets a 409 `conflict_error`, reads the destination again and retries.